A sampling request sent by a Model Context Protocol (MCP) server while it handles a resource or prompt request is meant to be covered by the same design as an elicitation sent during a tool call. Tool calls and elicitations are only the running examples, chosen as proxies for client-initiated and server-initiated requests in general. The generic mechanism behind them is Multi Round-Trip Requests, set out in SEP-2322 of 2026-02-03, which also specifies the subset of client requests that may carry a server-initiated request.